A student building a demo that draws animated shapes into a Zoom session has set her frame size once at startup. She asks what her code should do if the SDK later proposes different dimensions.

The Zoom Video SDK on Windows reports this through the `IZoomVideoSDKVideoSource::onPropertyChange` callback, which passes the list of supported capabilities and a new suggested `VideoSourceCapability`. The "Send Raw Video" example in the Zoom plugin of Anthropic's knowledge-work-plugins repository prints the new size and overwrites its stored width, height and frame rate with the suggestion:

```cpp
void VideoSource::onPropertyChange(IVideoSDKVector<VideoSourceCapability>* support_cap_list,
                                    VideoSourceCapability suggest_cap) {
    m_width = suggest_cap.width;
    m_height = suggest_cap.height;
    m_fps = suggest_cap.frame;
}
```

Here the suggestion is passed by value, whereas `onInitialize` receives it by reference.